A designer is reworking the screens of a modified GPLv3 program before its code is released. She asks whether each screen-based interface needs to show copyright and warranty information.

Under section 5(d) of GPLv3, if a modified work has interactive user interfaces, each must display Appropriate Legal Notices. The license defines these as a convenient, prominently visible feature that shows an appropriate copyright notice and tells the user that there is no warranty (except where warranties are provided), that licensees may convey the work under the license, and how to view a copy of it. A prominent menu item meets the criterion.

One exception applies: if the original Program has interactive interfaces that do not display these notices, her modified work need not make them do so. The anthropics/skills repository reproduces GPLv3 in `THIRD_PARTY_NOTICES.md` as the license for FFmpeg 7.0.2.